**New to this. Cowork on my Ubuntu machine says "Cowork requires hardware virtualization (KVM)". Why would a desktop app need virtualization?**

Cowork is the part of the Claude desktop app that handles longer agentic work, and on Linux (where the app is in beta) those tasks run inside a virtual machine. The desktop app hosts that virtual machine using QEMU and KVM, which is why Cowork depends on hardware virtualization. The message "Cowork requires hardware virtualization (KVM)" appears when hardware virtualization isn't turned on. The switch is in your computer's firmware settings, so enable hardware virtualization there and then launch the Claude desktop app again.